# Questions and answers: single sessions in Claude Code Remote Control

Remote Control connects claude.ai/code and the Claude mobile app to Claude Code sessions on your machine. These questions come up when working with one session at a time.

**I stopped my `claude remote-control` server two hours ago. Can I restore just its first session?**
Yes. Run `claude remote-control --continue` in the same directory. It is usable for about four hours after the stop, revives only the session the server began with, and quits when that session ends. If the directory holds no record, Claude Code falls back to the newest record among the repository's other git worktrees.

**What if I need a different session?**
Run `claude remote-control --session-id <id>` in that directory. Take the ID from the session's claude.ai/code URL, between `/code/` and any `?`. The command restores that session alone and exits when it ends.

**Does archiving block either flag?**
Not on Claude Code v2.1.228 or later, where `--continue` and `--session-id` both unarchive the session.

**Why did Fork fail at claude.ai/code?**
Forking, which opens a new session from a point in the conversation, needs Claude Code v2.1.277 or later. It also fails on a server started with `--spawn session`, which has room for only one session. Claude Code declines forks of sessions hosted by the VS Code extension or another Agent SDK app. If it declined a busy session, wait until the session is idle and fork again.

**What does `Remote Control not started here` mean?**
You resumed a conversation in a second terminal while the first terminal still has Remote Control on. To move Remote Control to the second terminal, run `/remote-control` there.